# Before, during and after: leaving an EFS bucket on Amazon S3

Moving a workspace to another bucket and ending the use of a bucket share the same precautions. They apply to customer-owned Amazon S3 storage under Enterprise Frontier Safeguards (EFS), a beta feature.

## Before the change

Look for open Safety Cases on the workspace. Respond to each one and wait until it closes, and only then change or remove the workspace's bucket. In the opposite order, Anthropic might not read your response file.

## While the old bucket is still needed

The old bucket stays, and so does Anthropic's access to it, until two conditions both hold:

1. Everything in the bucket is past the retention period.
2. The bucket no longer appears under **Storage destinations** on the Data retention page of the Claude Console.

Leave the bucket's KMS key alone for as long as you keep the bucket. Disabling the key or scheduling its deletion makes writes and reads start to fail, and the key then has to be restored.

## After both conditions hold

Expect the bucket to still contain something, because some objects stay in it beyond this point. The KMS rule continues to apply if you hold on to the bucket.

## If the bucket was deleted along the way

Someone may delete a bucket that a workspace has used and then want to put it back. While its storage destination remains listed, the old name must not be reused for a recreated bucket. Set up a new bucket and give it a new name.